Suppose a Ruby command-line program should show a Claude API reply while it is still being generated. The program opens a stream with `client.messages.stream` and then needs each piece of text the moment it comes in. The Ruby SDK supplies those pieces through the stream's `text` helper, which is looped over with `each`:

```ruby
stream = client.messages.stream(
  model: :"claude-opus-5-6",
  max_tokens: 64000,
  messages: [{ role: "user", content: "Write a haiku" }]
)
stream.text.each { |text| print(text) }
```